**`results.jsonl` and `errors.jsonl` in spend checks**

`results.jsonl` and `errors.jsonl` are the files from which an eval hill-climbing loop on a Claude-powered app recomputes cumulative spend when cost is a guardrail. The total comes from the `results.jsonl` files plus the billed usage on any failed attempts logged in `errors.jsonl`. It is recalculated every round and checked against the ceiling agreed with the user. Going over the ceiling requires asking first. Reaching it while the test score is clearly still climbing is a reason to offer to continue, and halting without that offer is also a mistake.